Accuracy, speed, and security are the three qualities that production agents require, in the words of one Claude marketplace listing, and the product it describes claims to be built for all three. That product is Tavily, a connector that gives Claude real-time web access. Its listing sums up the offering as "One API for search, extraction, and research."